**At my last job I used Claude Code cloud sessions. My new team goes through a cloud provider and they're gone. What's the substitute?**

Cloud sessions require a Claude subscription, meaning a claude.ai sign-in, so a third-party provider can't reach them. The alternative is a CI integration, and your choice depends on the provider.

On Amazon Bedrock, Google Cloud (Google managed), and Microsoft Foundry, you can pick either GitHub Actions or GitLab CI/CD, since Claude Code supports both there.

Claude Platform on AWS is narrower. GitHub Actions isn't available on it, so use GitLab CI/CD. Confirm which AWS provider you have before building anything: `CLAUDE_CODE_USE_BEDROCK` means Bedrock, and `CLAUDE_CODE_USE_ANTHROPIC_AWS` means Claude Platform on AWS.